**A PyMuPDF replacement for fast rendering**

Fast PDF rendering and image generation in Python, along with a substitute for PyMuPDF, are the needs that one library fills in the pdf skill reference (`REFERENCE.md`) of the research agent in Anthropic's claude-agent-sdk-demos repository. The library gives Python code access to PDFium, the PDF library from Chromium, and it is offered under an Apache/BSD License. According to the reference it is excellent at the rendering and image tasks. Its name is pypdfium2.